A consultant building Claude workflows for a client faces two requests. The client wants every conversation to follow the firm's data analysis method, and also wants one research job to run independently with a limited set of tools. She asks whether one mechanism fits both.

Anthropic's "Skills explained" guide points to two different tools. Skills, folders of instructions, scripts and resources that Claude loads when relevant, are recommended for capabilities that any Claude instance can load and use. The guide likens them to training materials that make Claude better at specific tasks across all conversations, which suits the analysis method.

Subagents are recommended for complete, self-contained agents designed for specific purposes that handle workflows independently. The guide's comparison is "specialized employees with their own context and tool permissions," which suits the research job. In its research agent example, the guide marks subagent configuration as Claude Code/SDK only.